Leaving every certificate in place, contacting your Anthropic account team, and continuing to check tokens is the Owner's course in one outcome of a Claude Enterprise MCP tunnel check. Three conditions lead there together: the team has no fingerprint on record for a certificate authority (CA), a proxy that is running might serve it, and a situation such as an unfinished replacement or a return to the old CA explains why it wasn't printed. The step that sets this course is "Allow for a CA that you have no record of."